Same day, 1-2 business days and 3-5 business days are the typical timelines for three ways of handling an incoming non-disclosure agreement. The shortest applies to GREEN NDAs, which are approved and sent for signature under delegation of authority. The middle figure covers YELLOW NDAs, which a designated reviewer receives with specific issues flagged. The longest is for RED NDAs, where counsel is engaged for a full review and a counterproposal or standard form is prepared. These pairings make up Step 6 (Routing Suggestion) of the `triage-nda` skill in the Legal plugin of Anthropic's knowledge-work-plugins repository.